**403 in one place, success in another**

*Odd one. Posting a `user.message` to my async tools session works from our backend, but a helper using a token limited to that single session gets a 403. It's the right session, so why the refusal?*

The kind of credential is the cause. In a Claude Managed Agents (beta) session with async tools, the API rejects a `user.message` event when the request uses a credential that Anthropic limited to one session, or one that Anthropic issued to the agent's environment. The status can be 403 or 400, so error handling should expect either.

Send the message from your own application, as your backend already does, instead of from the helper.